**Counting handovers in a streamed Claude reply**

Counting `message_start` events won't tell you how many models worked on a streamed reply after refusals, because there is just one. Count `fallback` blocks: each marks one handover. For usage, wait for the last `message_delta`, which carries `usage.iterations`. The reply reads as one continuous stream because the events of each fallback model are added to the open one. That merging is done by the client-side refusal fallback middleware, a beta part of the Python, TypeScript, C#, Go, Java, PHP, and Ruby SDKs.